An Admin API key with only the `read:plugins` scope cannot read another organization's Plugin shares: pointing it at any organization other than its own produces a 404. The same holds for every key except `read:org_audit` or `read:compliance_org_data` keys created for all of a parent's linked organizations. Separately, a key that lacks an organization of its own always has to name one. Both rules govern the `organization_id` query parameter on List Plugin Shares, `GET /v1/organizations/plugins/{plugin_id}/shares`, in the Plugins API that the Claude API offers to Claude Enterprise organizations.